The Security posture page in claude.ai can be turned off for an organization, and that state affects the Compliance API. While the page is off, the Security posture endpoint returns 404 for the organization, and a key for the parent organization receives the same 404. This lasts until the page is turned on. Separately, some organizations get 404 even though the page was not turned off and all three availability conditions hold: Claude Enterprise plan, Security posture available to the organization, and Compliance API enabled on the parent organization.